**Looking for a way to set a password in the Claude Console**

People who log in to the Claude Console with an emailed link may want a password of their own for the account. No such option exists at this time. Access comes through Google account credentials, the emailed login link, or, for members of an organization that has configured single sign-on, a redirect to the SSO provider. Creating a dedicated Console password is currently not possible.